A news app sends each incoming article to the Claude API for a summary. Every request opens with the article itself, so no two requests start alike. The developer turned on caching to save money, yet nothing is ever read from the cache.

Prompt caching reuses a prefix, the identical opening portion shared between requests, up to a marker like this one:

```json
"cache_control": {"type": "ephemeral"}
```

When prompts differ from the very beginning, for example when the first 1K tokens change on each request, no reusable prefix exists. Each call then pays the cache-write premium, the extra charge for storing an entry, and gets zero reads in return.

For this workload the right step is to remove `cache_control`. The marker becomes useful when requests share a large fixed preamble at the front, with the breakpoint at the end of that shared part.